**Q: So the format of the handoff from `design-space-explore` to the trade study is fixed by a shared file, not made up on each run?**

Correct. When the Claude for Manufacturing `design-space-explore` skill emits its output, it loads the shared contract `../../shared/contracts/variant-manifest.md`. That file defines the exact manifest shape that the `trade-study-report` skill consumes. The manifest records the parameters varied, the parametric check result and, for each CAD variant, its ID, parameter values, computed properties, status and document reference. Failed or skipped variants stay in it and are never dropped, because a missing row would look the same as a variant nobody considered, and the trade study would then report a narrower design space than the one explored.